The constants `anthropic.HUMAN_PROMPT` and `anthropic.AI_PROMPT` were removed in the `anthropic` Python SDK 1.x without successors. That sets them apart from the other removed names: `BetaBase64PDFBlockParam`, `Transport`, `ProxiesTypes` and `READ_MAX_BYTES` each map to a new name, while these two map to nothing. An import of either constant breaks after the upgrade from 0.x, and swapping in a different identifier is not an available repair.